A freelancer is hired to score a ski resort's Claude-powered trip assistant. She drafts a runner, the script that feeds test inputs to the app, assuming plain text comes back. The first run breaks because the assistant returns JSON.

Reading the entry point first would have caught this. The entry point is the function, endpoint or script that turns user input into the output that matters. Before writing an eval runner, read enough of it to know five things:

1. The model.
2. The provider: the first-party Anthropic API, Claude Platform on AWS, Amazon Bedrock, Vertex AI or Foundry.
3. The system prompt.
4. The tools.
5. The output's form: text, JSON, a tool trajectory or a file.

The provider also decides which client class and model-ID format the runner's own code must use.